**Q: I want one PHP middleware that reads response bodies for both `create()` and `createStream()` calls to Claude. Same code for both?**

No, the two cases need different handling in the Anthropic PHP SDK. For a regular response, reading the body is allowed provided you leave something the SDK can decode afterward: either rewind the body once you finish, or return `$response->withBody(...)` carrying a fresh body.

Streaming responses, such as those from `$client->messages->createStream(...)`, don't offer the rewind route, because a streaming body can't be rewound. Your middleware has to pass those through without reading them. Write it so that body inspection applies only to non-streaming responses.